**I'm a bit nervous here. If I hide most of my tool definitions behind tool search to save money, won't my agent get worse at its job?**

In Anthropic's measurement on Claude Sonnet 5 (August 19, 2026, prompt caching on), accuracy stayed in the same range either way. A triage agent labeled 20 issues, scored by exact match against gold labels, meaning the reference answers. Real tool definitions from public MCP servers brought its total to between 7 and 502 tools, either all loaded or with the added ones marked `defer_loading`. Across three runs per configuration, every run got 15 to 18 issues right. Read that result narrowly: the agent only ever called its own two always-loaded tools, so the test doesn't cover tasks that depend on finding a deferred tool.